**Q: I assumed the meeting notes skill in Automations.app's Google Docs plugin only pulls out action items. Is that all it finds?**

It finds more than that. The skill is named google-docs-meeting-decisions, and it is part of Google Docs Skills - Automations.app, a plugin in the Claude marketplace. Its listing says it extracts three kinds of items from Google Docs meeting notes: decisions, proposals and follow-up actions. Follow-up actions are only one of the three, since decisions and proposals are each named as well. Meeting notes are one of the areas covered by the plugin's 12 Google Docs skills.